Aquarium owners chat with a fish-care app that looks up water parameters through tools and accepts tank photos. Its developer wants to reuse the long care guide across turns and wonders whether the choice of model, the tools or the photos rule that out.

None of them does. Prompt caching on the Claude API is supported on all active Claude models and works alongside other API features, including tool use and vision. On the Messages API, adding `"cache_control": {"type": "ephemeral"}` at the top level of the request enables it.

Two kinds of change break the cache, however: modifying tool use settings, and changing whether the prompt contains images. When an owner attaches the first photo to a chat that was text-only, the cache breaks, and removing all images from the prompt does the same. The developer keeps tool use settings constant from request to request to preserve hits.